This Claude API 400 `invalid_request_error` means that the requested model always thinks:

```text
"thinking.type.disabled" is not supported for this model. Use "thinking.type.adaptive" and to minimize thinking, set "output_config.effort" to "low".
```

A model of this kind answers a request with the thinking type `"between_tools"` using the same message, with that name in it. There are two ways forward: leave out the `thinking` parameter and lower the effort, or change to a model that can turn off thinking.